**Q: I assumed the rules are looser when you talk to Claude instead of typing, since the misuse checks are built for text. True?**

That assumption is wrong. Anthropic's usage policy stays fully enforced in Claude's voice mode, the feature that lets you speak to Claude and hear spoken replies. All of the standard systems for detecting model misuse and enforcing the policy actively monitor voice interactions, so speaking a request aloud doesn't take it outside those checks.

Policy enforcement is one of several safeguards in voice mode. The others include a limited, preset set of voices and a design that generates original responses instead of mimicking specific speech patterns, both of which guard against impersonation.